"Fusion not connected — no model built" on an internal cost sheet means the quote was prepared without Autodesk Fusion. One of two things stood in for the model. Either the estimator confirmed at Gate 3 a hand-entered feature list, prefilled from the drawing, each row cited and tagged `origin: hand_entered`; or the design step (step 7) was skipped and, after Gate 3, hours came from whichever rung of the ladder existed, down to first principles, with a label. That is how the rfq-to-quote skill in the Claude for Manufacturing plugin finishes without Fusion.